**Worked example: an Owner's announcement before a Claude Enterprise seat migration**

An Owner of a Claude Enterprise organization learns that Anthropic will convert the company's Standard and Premium seats to the single usage-based Claude Enterprise seat. Employees sign in through single sign-on (SSO) on a verified company domain. She drafts this message:

> Anthropic is moving our Claude Enterprise organization from Standard and Premium seats to one Claude Enterprise seat type. Expect to lose access to Claude while the migration is under way. When I confirm that it has finished, log out of Claude and log back in. You will sign in through SSO just as you do today. Your conversations, projects, memories and uploaded files are preserved. Your profile may show "Claude Enterprise" as your seat type.

Each instruction rests on a specific part of how the migration works.

The logout request goes to the whole company, with the Primary Owner and the other Owners on the recipient list, because all employees need to log out and back in. She ties it to completion, since the step belongs after Anthropic finishes the conversion. Its purpose is to refresh the experience and ensure that legacy settings from the old seat structure are not cached.

She can promise that SSO sign-in is unchanged because SSO configuration and domain verification are set at the organization level, and the seat type rename does not touch either one.

She sends no new invitations. Seats convert in place, and nobody has to be removed and re-added.